# Troubleshooting entry: Entra sign-in errors that trace back to the app registration

**Applies to:** the Microsoft 365 connector in Claude Desktop, Claude for Government. The connector signs members in through an application that an administrator registers in Microsoft Entra ID. Four sign-in errors point to a setting on that registration.

**`AADSTS50011`.** A redirect URI is wrong in one of three ways: it is absent from the registration, it was typed with a different value, or it was placed under the **Web** platform when it belongs under **Mobile and desktop applications**. The error text includes the URI that Claude Desktop sent. Read it from the message, then add or correct that URI under **Mobile and desktop applications**.

**`AADSTS900971` (macOS).** The registration has no redirect URI for brokered sign-in on macOS, the path that uses the operating system's account picker. Add this value under **Mobile and desktop applications**:

```
msauth.com.anthropic.claudefordesktop://auth
```

**`AADSTS7000218`.** The **Allow public client flows** setting on the registration is **No**. Change it to **Yes**.

**`AADSTS65001`, or a Microsoft consent prompt after admin consent was granted.** Either the tenant has not approved the Microsoft Graph permissions, or the connector is requesting a permission that is not listed under **API permissions**, so **Grant admin consent** never covered it. Check that **API permissions** contains every permission selected under **Access** on the **Microsoft 365** card of the Config page, together with `User.Read` and `offline_access`. Add whatever is missing and select **Grant admin consent**.

Registering the application and approving tenant-wide permissions takes someone with the **Cloud Application Administrator**, **Application Administrator**, or **Global Administrator** role in the Entra tenant.